# Configuration review: Claude Desktop settings where one mistake spreads

**Submitted `allowedWorkspaceFolders` entries for an SSH host**

```text
work
~/work/../shared
~/Work/%X%/a      (read-only entry)
```

*Line 1:* Since Claude Desktop v3.6556.1 (2026-10-22), Code leaves out an SSH host entry that is not a full path for that host, and the entry allows nothing. Write `~/work`. A Windows host needs the form `C:\work`, because `\work` fails too.

*Line 2:* An entry containing `..` is also left out. If a listed path turns out to be a symbolic link inside another listed folder, replace it with the folder it points to.

*Line 3:* The same version changed read-only entries that contain an unset or unsupported `%VAR%`, and on SSH hosts any `%VAR%` counts. The folder holding the variable turns read-only, here `~/Work`. A variable at the start of the entry would turn every allowed folder read-only. Another system's variable, such as `%APPDATA%` on macOS or SSH, is still ignored.

**Submitted line in a `PreToolUse` hook written for Bash**

```json
"shell": "powershell"
```

In third-party deployments, v4.29.0 (2026-10-27) made a failed `PreToolUse` or `PermissionRequest` hook with this line block the call on PCs without Git for Windows, unless it sets `args` or `"onFailure": "continue"`. For this Bash hook, delete `shell`, add `"onFailure": "block"` to preserve blocking, install Git, then reopen Claude.

**Before adding `platformOverrides`**

Version 4.29.0 added this key to local, remote and web search `managedMcpServers` entries in third-party deployments, to vary a server's command, arguments, environment or helper across Windows, macOS and Linux. Check all three, because an invalid Linux value removes the server from Windows and macOS devices as well.